Session metadata in Anthropic's Compliance API differs between the two session families. Local sessions (on users' machines) provide the owner as `user.id` and email address, plus organization, workspace, `product_surface`, `created_at`, and `updated_at`, from the list and retrieve endpoints. They carry no `status`. Remote sessions (in the cloud) provide owner, organization, status, timestamps, `product_surface`, and `scheduled_task_id`, from the list endpoint.